The default settings in the Claude app work well for everyday tasks. Simple questions, basic information requests and general writing need neither extra effort (how thorough each response is) nor thinking (reasoning before the response). Complex tasks are the ones that benefit from a higher effort level, thinking turned on, or both. The gains are greatest for mathematical calculations and proofs, competition-level coding challenges, comprehensive project planning, detailed document analysis and multi-step technical problems.